"Figure 7 - Valuation Football Field", "Figure 6 - DCF Sensitivity Analysis ($/share)" and "Figure 1 - [Company] Stock Price Performance" are sample chart titles for an equity research initiation report. They illustrate a format that gives the figure number followed by the company, the specific metric and the kind of chart or analysis, written as "Figure X - [Company] [Specific Metric] [Type of Chart/Analysis]". Both the format and the samples appear in the report template of the initiating-coverage skill in Anthropic's anthropics/financial-services repository.